A Microsoft 365 tool marked **Needs approval** can still run with no prompt when a Claude conversation is in **Auto**, a mode that new conversations can begin in. There, Claude can go ahead unless an automated check judges the action risky, and risky actions can slip past that check. Choosing **Skip all approvals** in Cowork drops even that check. To approve each change the Microsoft 365 connector makes, choose **Manual** (sometimes labeled **Manually approve**) under **Permission mode**, where the message box offers it. On iOS and Android, the setting is behind **+**.